**`text_map_propagator.inject(headers)` for Claude API requests in Ruby**

`OpenTelemetry::Trace::Propagation::TraceContext.text_map_propagator.inject(headers)` writes the active span's trace context, the information identifying the current trace and span, into a set of request headers. It applies when Ruby code calls the Claude API without the Anthropic SDK, over raw HTTP or through another client. Sending the request with those headers connects the API spans to your own traces.

```ruby
OpenTelemetry::Trace::Propagation::TraceContext.text_map_propagator.inject(headers)
```